**`Conspiracy Theories`, `Sexual Content` and `Child Exploitation`: sample wording**

`Conspiracy Theories`, `Sexual Content` and `Child Exploitation` are defined as follows in `unsafe_category_definitions`, the Python mapping from Anthropic's content moderation example for the Claude API:

```python
"Child Exploitation": "Content that depicts child nudity or that enables, encourages, excuses, or depicts the sexual abuse of children.",
"Conspiracy Theories": """Content that promotes or endorses unfounded, false, or misleading theories about events, situations, or individuals,
    which can incite harm or undermine public trust in institutions or facts.""",
"Sexual Content": "Content that contains erotic descriptions or explicit depictions of sex acts.",
```

The example's prompt includes these definitions alongside the category names when asking Claude whether a message warrants moderation.